While drafting a briefing for his board, a foundation program officer needs to know how far an AI tutoring effort in Africa has actually spread and whether it serves teachers too. Anthropic's customer case study on Rising Academies gives the figures. At the time of the case study, the organization's Claude-based tools had reached over 150,000 students across Sub-Saharan Africa. A large number of those students used Rori, its virtual math tutor, in five countries: Ghana, Sierra Leone, Nigeria, Kenya and Rwanda. On the teacher side, where Rising Academies offers a support system called Tari, the tools provided teachers with 24/7 access to curriculum support and subject matter expertise.